# Alert rules for a fleet of sessions with async tools

These paging rules cover Claude Managed Agents (beta) sessions in which agents run scripts through async tools. Each rule comes with the platform behavior that shapes it.

**Rule 1: record stops when they happen, and don't infer them from idle reasons alone.** When a call waits on you after a stop other than the budget, the thread idles with `requires_action`, and no later idle event has the stop's own reason. The agent can continue after your answer or message, and a subagent's thread doesn't terminate.

**Rule 2: page once per refusal.** Idle events report a refusal in `stop_details` (`stopDetails` in Java and PHP, `StopDetails` in C# and Go). Later idle events can repeat the report until the next model request, so treat repeats as the same refusal.

**Rule 3: accept that refusal coverage is uneven.** A `requires_action` idle event reports the refusal even when it gave no category or explanation. An `end_turn` idle event reports it only if the refusal gave one of them.

**Rule 4: flag a primary thread that stays `running` after a stop other than the budget.** One cause is that the server paused scripts while the agent has a lot of unread output. Unless a call waits on you, the thread stays that way until someone sends a message or an interrupt. After a few hours with neither, a `session.error` event arrives and the thread idles with `retries_exhausted`. After an `exhausted` error from outside a model request (a `session.error` whose `retry_status` has the type `exhausted`), the server ends the paused scripts instead, as it also does on a subagent's thread.